# Computer toolset tool use blocks in the Claude beta Messages API

The computer toolset in Anthropic's beta Messages API is a set of actions that operate a screen, mouse and keyboard. A call to one of these actions is represented as a tool use block, and each action has a block type of its own. The umbrella type `BetaComputerToolUseBlock` is a union of 17 such types. Among them are blocks for the keyboard actions `key`, `hold_key` and `type`, the pointer actions `cursor_position`, `mouse_move`, `left_mouse_down`, `left_mouse_up` and `left_click_drag`, and the clicks `left_click`, `right_click`, `middle_click`, `double_click` and `triple_click`.

Although the actions differ, their blocks are built the same way. `BetaComputerRightClickToolUseBlock`, `BetaComputerScreenshotToolUseBlock` and `BetaComputerScrollToolUseBlock` all carry these fields:

- `type` is `"tool_use"`, which is also its default.
- `id` is a string that matches the pattern `^[a-zA-Z0-9_-]+$`.
- `input` holds the arguments specific to the action.
- `name` equals the action, such as `"right_click"`, `"screenshot"` or `"scroll"`.
- `toolset_name` is `"computer"`.
- `caller` is optional.

The `caller` field has the type `BetaToolUseCaller`. It records which party invoked the tool call, and there are two possibilities: the model directly, or a server tool acting on the model's behalf.

Input types and config types are separate. For the `screenshot` action, `BetaComputerScreenshotInput` describes the call, which takes a screenshot of the screen, while `BetaComputerScreenshotConfig` holds that action's config overrides. The `scroll` action has a matching config type, `BetaComputerScrollConfig`.